A general contractor named Rosa has several jobs stalled on other people: a permit, a client's tile choice, an electrician's quote. She needs to decide whom to chase first.

Asking Claude "what am I waiting on" is the request that fits. The task-management skill in the productivity plugin from anthropics/knowledge-work-plugins tells Claude to answer it in two steps: read the Waiting On section of `TASKS.md`, the task file shared by Claude and the user, and note how long each item has been waiting.

The skill's conventions support the second step, because waiting items are supposed to include "since [date]". If Rosa's permit entry carries an older date than the electrician's quote, the answer she gets is meant to state each wait, and she can see which item has been stuck longest before she picks up the phone.